**When `agent()` resolves to `null`**

`agent()`, the function that spawns one subagent in a Claude Code dynamic workflow script, resolves to `null` in two situations: you stop the agent mid-run, or it hits an unrecoverable API error. `pipeline()`, which runs one subagent per list item, does not remove these values. Every `null` stays in its results array, including the slot of an agent that stalled on every attempt. JavaScript's `.filter(Boolean)` drops those entries from an `audits` array returned by `pipeline()`:

```javascript
return audits.filter(Boolean)
```